# Design note: four cases in one event loop

A Python client for async tools in Claude Managed Agents (beta, header `managed-agents-2026-04-01`) has two jobs at once. It runs a slow custom tool in the background, and it keeps talking to the agent in the same session. A release agent can then draft a release note while a deploy is still going. One loop over the session's event stream coordinates both jobs.

```python
with client.beta.sessions.events.stream(session_id) as stream:
    send_message("Deploy main to staging.")
    for event in stream:
        match event.type:
            case "agent.custom_tool_use" if event.name == "deploy":
                threading.Thread(target=deploy, args=(event.id, event.input)).start()
                send_message("While that runs, draft the release note.")
            case "agent.message":
                for block in event.content:
                    if block.type == "text":
                        print(block.text)
            case "session.status_idle":
                if event.stop_reason.type != "requires_action":
                    print(f"Session idle: {event.stop_reason.type}")
                    break
            case "session.status_terminated":
                break
```

Here `send_message` is the client's own helper that sends a `user.message` event, and `deploy` is its function that runs the tool and sends the result.

**Order.** The stream is opened first, and the opening message goes out inside the `with` block.

**Tool calls.** An `agent.custom_tool_use` event carries `name`, `id` and `input`. The thread takes the slow work, which leaves the loop free to send a message and read further events. This case doesn't check a call's permission outcome, so the loop suits only tools on `always_allow`.

**Replies.** Each `agent.message` holds a list of blocks in `content`, and the loop prints those of type `"text"`.

**Exits.** An idle status with `requires_action` means that a call waits on the client, so the turn continues and the loop reads on. Any other stop reason ends the loop, as does `session.status_terminated`. The reason `end_turn` shows that the turn is over.